`/eval-builder` in Claude Code has two uses. The first is testing the `/code-review` command against bugs from a repository's past pull requests and tuning `REVIEW.md` from the results. The second is testing a custom classifier for Claude Approvals. A classifier test is started by adding the word `classifier` and the classifier's name, as in this example for one named `change_risk`:

```text
/eval-builder classifier change_risk
```

The command is in public beta, and a classifier's `outputs` key has to use `criteria` or `ordinal` types to be tested.